After requesting an estate review between appointments, an advisor glances at the chat window. She wants the headline there, and she wants it to agree with the document she will carry into the meeting.

The Summary-First Convention in the estate-and-tax-brief skill, part of Anthropic's Claude for Financial Advisors plugin, governs that reply. Once the brief file is written, the chat opens with the same Executive Summary that opens the brief. The skill specifies the same sentences, so Claude is told not to compose a second summary for chat. The reply then moves to its close. The comparison table of intended versus actual titling and the prioritized flags stay in the file, under the skill's instruction "don't walk the advisor through what they can read." For account-level detail, she opens the markdown file.